Automation, Augmentation, and Agency are the three major ways of interacting with AI that the AI Fluency Framework names. The framework's four core competencies, the 4Ds (Delegation, Description, Discernment, and Diligence), apply across all three of them. The Claude Academy course "AI Fluency: Framework and Foundations" emphasizes this point in its conclusion, so no competency is limited to one way of interacting.